`require-tests-run`, an example rule in the hookify plugin from Anthropic's claude-plugins-official repository, has exactly one entry in its `conditions` list:

```yaml
conditions:
  - field: transcript
    operator: not_contains
    pattern: npm test|pytest|cargo test
```

The `field` says what to inspect, here the transcript. The `operator` is `not_contains`, so the condition concerns text that is missing. The `pattern` names three test commands separated by `|`. Together these settings mean that the rule is meant to trigger when none of `npm test`, `pytest` or `cargo test` appears in the transcript.